A CTO wants to know how close her team's agent is to launch. Anthropic's article "Don't let infrastructure slow down your agent build" (December 14, 2026) offers questions that quickly show the distance from production-ready:

- Can the agent read realistic data in an eval (test) environment without touching prod? Can it retrieve production data?
- Does a test case run twice, a week apart, get identical inputs?
- Does switching from eval to production require changing the agent?
- Can someone other than the author start a full evaluation run?
- Is there an approved place to deploy, with its network policy reviewed?
- For last week's failed case, can you open the transcript and name the agent version?
- Do experts know how many test cases to write, in what format, and by when?
- Are security and compliance requirements in writing?
- How much agent traffic can each live system handle?